**Scheduling a meeting for an inactive or unknown Zoom user**

Two situations produce the same failure when a Zoom user and a meeting are provisioned in sequence: the user has not activated yet, or the user cannot be found. Waiting for activation addresses the first, and verifying the user ID addresses the second. The partner-built Zoom plugin's guide to chaining user creation with meeting creation lists both under one error, 404 Not Found.